For thinking titles, the Claude Messages API's beta status lines streamed during thinking, two data-handling programs give opposite answers. Zero data retention: eligible, with restrictions that apply to Covered Models. HIPAA readiness: not eligible. When an organization is HIPAA-enabled, every request that includes the `thinking-display-titles-2026-12-01` header comes back with a 400 error. Such an organization omits the header and sets `thinking.display` to something other than `"titles"`.